The RBAC endpoints for Claude Enterprise organizations (`.rbac_groups` and `.rbac_roles` under `client.beta.organization` in the Anthropic SDKs, Python spelling) lose three response fields on API version `2026-10-21`, and no error announces it. Newer SDK and `ant` CLI releases send that version by default.

| Resource | Operations | Removed | Read instead |
| --- | --- | --- | --- |
| RBAC groups | create, list, retrieve, update | `roles` | `role_ids` |
| RBAC group members | list, add, remove | `group_id` | `rbac_group_id` |
| RBAC roles | list, retrieve | `name` | `display_name` |